Hana leads a small electronics group and asks whether engineers had really been turning messy chip manuals into schematics with an AI agent, and how well it went. Anthropic's December 12, 2025 article on Diode Computers says electrical engineers were already using Claude Code to auto-generate reference designs from unstructured documentation, before those designs were reviewed. A reference design lays out the supporting parts a chip needs, and these were written in Zener, Diode's language for describing printed circuit board schematics. The article also says there was room for improvement, both in Claude's agentic performance at generating the designs and in its general understanding of this task. The reason it gives is the novelty of the environment, which includes domain-specific tooling and requires deep subject matter expertise.